Halfway through a monthly ad review, a yoga studio owner watches the link to her ad account throw an error. She has a class to teach in an hour and doesn't want the review to hang.

The ad-manager skill in Anthropic's Small Business plugin gives Claude a rule for this, under "Check before assuming." If a TikTok call or a Zapier action fails, Claude should not retry in a loop and should not stall. It should say that the path is not available, switch to the CSV export path, and keep going. She downloads a file from the ad platform and the review continues.

The skill adds a related limit: never call a platform that has no native connector directly. Such a platform, Google Ads for example, runs through a built Zapier connection or a CSV.